Twenty-one top-level fields describe one lawsuit or dispute in the matter log of Anthropic's litigation-legal plugin. Identity comes from `id` (the slug, a short hyphenated matter name), `name`, `type`, `role`, `counterparty` and `jurisdiction`. Progress and origin sit in `status`, `stage` and `source`; assessment in `conflicts`, `risk`, `materiality` and `exposure_range`; people in `outside_counsel` and `internal_owners`. The rest are `legal_hold`, `related_matters`, `opened`, `next_deadline`, `last_updated` and `path`, which points to `matters/[slug]/`. This layout appears in the sample-data `_log.yaml` row of the `/matter-intake` skill in the claude-for-legal repository, which closes with:

```yaml
  last_updated: 2026-04-20
  path: matters/acme-v-us-2026/
```